Typing `--chrome` at every launch is unnecessary if you always want Chrome integration in Claude Code. Out of the box, interactive CLI sessions begin with the integration off, and Claude Code may offer to set it up. One line in the global config file `~/.claude.json` turns it on whenever such a session starts:

```json
{
  "claudeInChromeDefaultEnabled": true
}
```

The key that does this, `claudeInChromeDefaultEnabled`, has no value until it is set and doesn't work from `settings.json`.